**Where Zoom GraphQL requests go**

`https://api.zoom.us/graphql` is the one address that application code calls when it queries or changes Zoom data with GraphQL. A separate address on another host, https://nws.zoom.us/graphql/playground, is the GraphQL playground. Both belong to the Zoom GraphQL API, which is in beta and requires signup, and both are recorded in the GraphQL reference that comes with the rest-api skill of the partner-built Zoom plugin in Anthropic's knowledge-work-plugins repository.